**I'd rather not hand-write the create, continue and retry logic for Claude's message threads. Does the SDK cover it?**

It does, through the thread helper. Message threads are the beta Messages API feature that stores a conversation on the server for a short time, and the helper builds each request of a thread for you. You configure it with the same fields as a Messages request (in Python, via `client.beta.messages.thread(...)`) and send one turn at a time.

The helper creates the thread on the first turn and continues it on later ones, sending only the new messages. It attaches the `message-threads-2026-08-12` beta header. When the API can't continue the thread and returns `thread_not_found`, the helper also replays the full conversation in a new create request.